**Tracing published text back to an account**

*Q: Hi all, hobbyist here! I post short stories that I draft with the Claude API. A friend says the AI marking works like a serial number, so anyone who decodes it would see my name or my company's account. Is that how it works?*

Your friend has the wrong picture. Anthropic's text watermark appears in text generated by supported Claude models, but it carries no information about you as the developer and none about your organization. It doesn't act as a serial number tied to whoever sent the request, so your name and your company's account aren't encoded in it. Anthropic's article "How Claude's text watermark works" (https://www.anthropic.com/news/claude-text-watermark) gives the background if you want to read further.